# Worked example: four steps to a first Claude Managed Agents run

The goal is to have `claude-opus-5-6` write a Fibonacci script through Claude Managed Agents (beta), using the Anthropic Python SDK and the Claude API.

**Step 1: the agent.** An agent fixes the model, the system prompt and the tools. The call lives under `client.beta.agents`, and its result carries `agent.id` and `agent.version`.

```python
from anthropic import Anthropic

client = Anthropic()

agent = client.beta.agents.create(
    name="Coding Assistant",
    model="claude-opus-5-6",
    system="You are a helpful coding assistant.",
    tools=[{
        "type": "agent_toolset_20260401",
        "configs": [
            {"name": "web_search", "enabled": False},
            {"name": "web_fetch", "enabled": False},
        ],
    }],
)
```

**Step 2: the environment.** The sandbox for the agent is described under `client.beta.environments`. This run chooses a cloud sandbox; a self-hosted sandbox is the option for running tools on infrastructure that you operate.

```python
environment = client.beta.environments.create(
    name="quickstart-env",
    config={
        "type": "cloud",
        "networking": {"type": "limited", "allow_package_managers": True},
    },
)
```

**Step 3: the session.** A session is a running instance of the agent, and `client.beta.sessions` builds it from the two IDs. One is passed as `agent`, the other as `environment_id`.

```python
session = client.beta.sessions.create(
    agent=agent.id,
    environment_id=environment.id,
    title="Quickstart session",
)
```

**Step 4: the conversation.** Both event calls sit under `client.beta.sessions.events`. The stream opens before anything is sent, the user event goes out next, and the `for` loop then handles events as they arrive.

```python
with client.beta.sessions.events.stream(session.id) as stream:
    client.beta.sessions.events.send(
        session.id,
        events=[{
            "type": "user.message",
            "content": [{
                "type": "text",
                "text": "Create a Python script that generates the first 20 Fibonacci numbers and saves them to fibonacci.txt",
            }],
        }],
    )
    for event in stream:
        print(event.type)
        if event.type == "session.status_idle":
            break
```

This loop prints only event types and stops when the session goes idle.